A tool-heavy agent built on Claude can fill its context window before a long task is finished. One remedy is to swap the accumulated history for a model-written summary whenever token usage passes a set limit, then carry on from there. In the Claude Agent Python SDK this is automatic context compaction, configured through `compaction_control`. It is useful with older models, or when a different, cheaper model should write the summaries. Developers on Opus 4.6 are pointed to server-side compaction, according to the November 24, 2025 Claude Cookbook tutorial on the subject.